**I maintain a polyglot service with a TypeScript front end, Go workers and some Python glue. Which of these can I put in front of a Claude Managed Agents agent for review?**

All three. Source code is a supported file type in Claude Managed Agents (beta), including Python (`.py`), JavaScript (`.js`), TypeScript (`.ts`), Go (`.go`), Rust (`.rs`) and others. Upload each file through the Files API, then mount them together when creating the session. In Python:

```python
resources = [
    {"type": "file", "file_id": "file_abc123", "mount_path": "/web/app.ts"},
    {"type": "file", "file_id": "file_def456", "mount_path": "/worker/main.go"},
    {"type": "file", "file_id": "file_ghi789", "mount_path": "/tools/sync.py"},
]
```

They arrive under `/mnt/session/uploads/` as read-only copies, up to a maximum of 500 files per session. On Amazon Bedrock, sessions get files without the Files API.